Projects and account information stay in a Claude account even after a user has cleared out chats. On consumer plans like Claude Pro and Claude Free, such data is retained until one of two things happens: the user deletes that data, or the user deletes the account. Deleting a conversation does not by itself remove these other items.